Picture asking an agent on the self-hosted Claude Managed Agents Docker Compose stack to run `hostname` with the bash tool. A reply arrives, yet the tool call hangs without finishing. The explanation is that no worker is polling the session's environment, and workers are what run sessions in sandbox containers. Their log is the next thing to read:

```bash
docker compose logs sandbox
```